An on-call bot for a game studio, running Claude Fable 5.1, has a `restart_server` tool whose description must change while incident conversations are still open. Its monitoring connector also returns a different tool list whenever it reconnects. Editing `tools` in place breaks preserved thinking, the Claude API check that binds each `thinking` block to the tool set in force when it was produced.

The `mid-conversation-tool-changes-2026-07-01` beta does not solve this directly. Its `tool_addition` works by reference, so it cannot say "the same tool, now with a different description", and a connector that re-lists has no natural append-only form. A strict workaround exists:

1. Declare the revised tool under a new name, such as `restart_server_v2`, with `defer_loading: true`.
2. Announce it with `tool_addition`.
3. Withdraw `restart_server` with `tool_removal`.

Freezing each tool's text per conversation is the simpler recommendation without `inline-tools-2026-09-15`; with that beta, send the changed definition by value.